A furniture retailer's analyst tool should compare revenue across sales territories, and its developer wants a small working request to adapt. Anthropic's Python quick start for programmatic tool calling, where Claude's code calls a tool from a code execution container, matches that goal:

```python
client = anthropic.Anthropic()

response = client.messages.create(
    model="claude-opus-5-6",
    max_tokens=4096,
    messages=[
        {
            "role": "user",
            "content": "Query sales data for the West, East, and Central regions, then tell me which region had the highest revenue",
        }
    ],
    tools=[
        {"type": "code_execution_20260120", "name": "code_execution"},
        {
            "name": "query_database",
            "description": "Execute a SQL query against the sales database. Returns a list of rows as JSON objects.",
            "input_schema": {
                "type": "object",
                "properties": {
                    "sql": {"type": "string", "description": "SQL query to execute"}
                },
                "required": ["sql"],
            },
            "allowed_callers": ["code_execution_20260120"],
        },
    ],
)
```

The `query_database` tool requires one `sql` string, and its description states that it returns a list of rows as JSON objects. In this example, the code written by `claude-opus-5-6` queries the database multiple times and aggregates the results. The response stops with `stop_reason: "tool_use"`, and the retailer's application returns the tool result so that the code can complete.